A cleanup script that archives the same Claude Managed Agents environment twice and then deletes it triggers two beta webhooks, not three: `environment.archived` for the first archival, nothing for the second, and `environment.deleted` for the deletion even though the environment was already archived. An update that leaves every field unchanged is silent too, since `environment.updated` requires a changed field. Webhooks also never report on the environment's work items.